Read access to a session in self-hosted Claude Managed Agents may reveal more than the conversation. The history can include an access token, and such a token also goes to the inference provider that answers model calls, to workers, and into your database and its backups. The cause is an MCP server placing the token in an answer such as a tool result. Removal by the Managed Agents server isn't guaranteed, and an unremoved token joins the session history.